A financial planner at a home-appliance maker is building next year's forecast. He wants several years of past figures for his category and some projections for the years ahead, in a few countries, without clicking through tables one at a time.

With the Euromonitor Passport connector for Claude, he can ask quantitative questions, the kind answered with numbers, in natural language. The connector retrieves data points, statistics, historical series (figures tracked over time) and forward-looking figures. He could ask for the past trend in one message and the outlook in the next. There is a boundary on what comes back: retrieval works across the industries and geographies in his company's Passport subscription. A country or category outside that subscription falls outside what he can query, so he should check coverage first.